`/v1/agents` and `/v1/sessions` are called in a fixed order in Claude Managed Agents. The agent has to exist first, so each flow opens with:

```
POST /v1/agents
```

The session, created at `/v1/sessions`, is a stateful interaction with that agent. It references the pre-created agent by ID, along with an environment (the template for container provisioning) and initial instructions.